**Listing an organization's Plugins with the Claude API**

A Claude Enterprise organization can hold Plugins in two kinds of places: plugin marketplaces that the organization owns, and personal plugin marketplaces that belong to individual members. The List Plugins endpoint of the Claude API, `GET /v1/organizations/plugins`, reads across both. It returns the Plugins created under the organization, with the newest first.

A Plugin in a member's personal marketplace is not summarized or trimmed in this list. It comes back with the same detail as a Plugin from one of the organization's own marketplaces. Its files are reachable too, through a separate call, the version archive endpoint. Downloads made that way can be recorded on the Compliance API activity feed.

List Plugins belongs to the Plugins API, which only Claude Enterprise organizations can use. Claude Platform (Claude Console) organizations have no access to it, and neither do organizations with HIPAA readiness enabled.

Three combinations of key and scope are accepted:

| Key | Scope | Condition |
|---|---|---|
| Admin API key | `read:plugins` | none |
| Admin API key | `read:org_audit` | none |
| Compliance Access Key | `read:compliance_org_data` | only while the Compliance API is enabled |

The condition in the last row matters for a long-running job. A script that authenticates with a Compliance Access Key depends on the Compliance API staying enabled, because the `read:compliance_org_data` scope is accepted only during that time. An Admin API key with `read:plugins` or `read:org_audit` does not carry that condition.